Extremal objects, such as the largest, smallest or leftmost one, often have properties that generic choices lack. A process often preserves something, like parity, a sum or a product modulo some number. Counting incidences, edges or sums over pairs in two ways, 2-coloring objects to get a parity statement, and pushing two variables of an inequality together or apart to see whether the expression rises or falls are further options. Anthropic's math-olympiad plugin groups these as olympiad-specific moves in its solver heuristics file, `solver_heuristics.md`.